Covered Models are the caveat to remember when asking whether calls that generate Claude responses qualify for zero data retention, abbreviated ZDR. Standard calls of that kind are eligible, but restrictions apply when the model is one of the Covered Models. The interface through which these calls are made is the Messages API, which gives direct prompting access to Claude and has stable status.